**Q: My saved agent has an `inference_geo` pin. I'd like one test session to run without it while leaving the agent alone. At what point can I do that?**

At session creation. In Claude Managed Agents (beta), the `inference_geo` pin belongs to the agent's model configuration, and there are two places to control it. You set it when you save the agent, or you set or clear it for a single session by passing a `model` override (`Model` in C# and Go) as you create that session. For your test, create the session with an override that clears the pin.

Once the session exists, the option is gone. Model configuration, including the pin, can't change mid-session; only `tools` and `mcp_servers` can be updated then.